Before adding anything to Claude, a volunteer who runs the printers at a community makerspace likes to know what an add-on contains and which outside address it talks to. For 3D Print Designer, a plugin in the Claude marketplace that turns a described part into an STL or 3MF file, the listing answers under "What's included." There are two components. The first is Pagespool for OpenSCAD, which connects to `api.pagespool.com`. The second is `3d-print-designer`, which is used when someone describes a functional part for a 3D printer in words or asks for an STL or 3MF file of one. The volunteer can therefore note one named outside address, `api.pagespool.com`, belonging to the Pagespool for OpenSCAD component, alongside the `3d-print-designer` component.